`BetaPluginShare` objects, which represent the shares that the owner of a member-owned Plugin has given, carry two limits in the Claude Platform's beta organization Plugins API. They are read-only in this API, so it can be used to read shares but not to change them. They also have no ID of their own.